**Analytics API** is an Admin Console setting in Claude for Government that controls whether the Analytics API is available to an organization's keys. It is off by default. When it is off, requests from those keys are refused, and existing keys stay listed so they can be revoked. Saving it as off for an organization can also exclude that organization from tenant usage keys, which are keys that read usage and estimated cost across organizations.